The oss-review skill in the ip-legal plugin of Anthropic's claude-for-legal repository ends its pre-delivery checklist with three items about the memo itself. Source tags must be applied to citations, with no `verify` tags stripped; examples of such tags are `[web search — verify]` and `[model knowledge — verify]`. The approver must be named per the practice profile, the team's configuration file for the plugin. Finally, the output must be marked with the work-product header, which is taken from the `## Outputs` part of that file.